A customer of a school-timetable platform emails to ask what value belongs where the template says `o-xxxxxxxxxx`, having found the file on Anthropic's public documentation site. The answer is to use a different file rather than fill in the blank. The seven-role CloudFormation template published there for a customer-held Amazon S3 bucket with Claude Platform's Enterprise Frontier Safeguards (EFS) is a copy for review only. It shows each role's full policy, but its trust policies hold a stand-in for Anthropic's AWS organization ID:

```yaml
aws:PrincipalOrgID: o-xxxxxxxxxx
```

That copy must not be deployed. The customer runs only the file that the Claude Console provides, from the **Connect storage** dialog box, and deploys it as it is. The published version remains useful beforehand, for reading what the bucket policy, the KMS key and the roles will allow before anything is created in the customer's AWS account.